**International, US and Australian editions of SNOMED CT in Claude**

The International edition, the US edition and the Australian edition of SNOMED CT are among those that Claude can work with. These three are examples and not a closed list, since every edition available on the connected backend is covered. The tool that provides this reach across editions is SNOMED International's connector on the Claude marketplace, SNOMED CT Terminology.